**Why some background processes survive a final response in Claude Code**

Suppose a dev server started during a Claude Code session is gone once a delegated task wraps up, while another keeps serving after Claude's final response. The difference comes from the starter. Commands launched in the background by a foreground subagent (an agent with its own context window that handles a task) end together with that subagent's run, including on failure or interruption. Those launched by the main conversation, or by a background subagent, continue past a final response. Three things end them: the process exits, it is stopped, or it hits its background time limit.